An advisor who wants to see what a thread with CAIS's assistant said, citations included, follows the address that closes each CAISey answer, under members.caisgroup.com/caisey/; it opens the full transcript and data visualizations. The Claude for Financial Advisors plugin keeps no record of the thread other than the session ID inside that address. Claude therefore returns it uncut, one time for each thread and regardless of the read's status, under `sources:` as `CAISey session: <the address>`. When a skill makes the read without a dispatch, this session link goes wherever the skill places a source link.